**Q: Our admin controls plugins and hasn't made the Finance plugin available. I guess I can't do the intercompany recon in Claude Cowork until they do?**

You can go ahead now. The Finance plugin is optional for intercompany reconciliation in Claude Cowork. When an admin manages plugins and this one isn't available yet, skip the install step, because the reconciliation prompt works without it. Put the subledger exports, FX rate sheet, and journal entry template in a working folder, point Cowork at it, and ask it to match the balances, sort the differences, and draft entries for the true breaks. The plugin adds the `/journal-entry` skill and seven other close-week skills as a starting point once you have access.